**Turning on integrations in a Claude organization**

*Admin on Claude Enterprise here. Which role can switch on integrations? Mine apparently can't.*

You need an Owner or the Primary Owner. On both Claude Team and Enterprise plans, four feature settings are reserved for those two built-in roles: enabling native integrations, enabling custom integrations, enabling capabilities and enabling public projects. Neither Users nor Admins have any of these four permissions, so what you're seeing as an Admin is expected. Ask an Owner or the Primary Owner to turn on the integration your team wants. They are also the roles that can modify roles, so they could move you to Owner if you'll be managing these settings yourself.